AES-256 is the floor for encrypting stored Zoom OAuth tokens, and keeping them as plain text is ruled out entirely. An app that saves tokens from Zoom should therefore encrypt them with at least that standard. The guidance comes from the zoom-oauth skill, the Zoom authentication reference in the partner-built Zoom plugin for Claude, hosted in the GitHub repository anthropics/knowledge-work-plugins.